# Self-test: predict what the ant CLI sends

Each question assumes the latest version of the `ant` CLI and, except in question 5, no key or token piped to the command. A profile is a named sign-in stored by `ant auth login`. The shell exports `ANTHROPIC_API_KEY` and `ANTHROPIC_BASE_URL`, and a signed-in profile named `work` exists.

**1. Which credential does `ANTHROPIC_PROFILE=work ant models list` use?**
It uses the API key. A key or `ANTHROPIC_AUTH_TOKEN` in the environment wins over the active profile and over one named by `ANTHROPIC_PROFILE`, and `ant` prints a note about this on stderr.

**2. Which credential does `ant --profile work models list` use?**
It uses the profile. The flag makes requests ignore `ANTHROPIC_API_KEY` and `ANTHROPIC_AUTH_TOKEN`, which makes it the way to use a profile while either variable is set. `Authorization` and `X-Api-Key` lines in `ANTHROPIC_CUSTOM_HEADERS` are dropped too.

**3. Which host receives the request from question 2?**
The exported `ANTHROPIC_BASE_URL` plays no part. No `--base-url` was passed, so the request goes to the profile's `base_url`, or to `https://api.anthropic.com` if the profile has none. Passing `--base-url` would take priority over both.

**4. After `ant auth logout --profile work`, does the command from question 2 fall back to the exported key?**
No. A signed-out profile passed with `--profile` makes requests fail if it holds no federation settings.

**5. How do you try a different API key for one run without editing the environment?**
Add `--api-key-stdin` and pipe the key to the command, which overrides the key for that run alone. The `--profile` rules in questions 2 to 4 are stated for commands without a piped key or token.